After the first dashboard and slide deck are done, new questions tend to come up: which communities are being served most effectively, or how one particular program is performing. A demographic breakdown sheet with satisfaction and completion rates by age group and zip code answers the first, and a dedicated deep-dive PowerPoint answers the second. Each can be requested from Claude with a follow-up prompt in the conversation where the original files were created.